Getting the request ID of a streamed Claude API response takes a different property than a regular call does in the Anthropic TypeScript SDK. A message assembled from a stream carries no `_request_id`, since the SDK places that only on top-level return values. With the `client.messages.stream()` helper, wait for the final message (or use a `text` event handler) and then read `stream.request_id`.

```typescript
const stream = client.messages.stream({
  max_tokens: 1024,
  messages: [{ role: "user", content: "Hello, Claude" }],
  model: "claude-opus-5-6"
});
await stream.finalMessage();
console.log(stream.request_id);
```